**`/` and `?` in vim NORMAL mode in Claude Code**

*What do `/` and `?` do in NORMAL mode?*

In Claude Code with vim mode on, pressing `/` while in NORMAL mode opens history search. It is the same feature that Ctrl+R opens in standard mode. Pressing `?` in NORMAL mode shows the help menu.

You enable vim mode with the Editor mode setting in `/config`, and Escape takes you from INSERT mode to NORMAL mode, where these two keys behave as described. Vim keys cannot be remapped through Claude Code's keybindings file, `~/.claude/keybindings.json`, because vim mode and keybindings operate independently of each other.